**A token spike after an afternoon of small edits**

Hamid tracks AI spending for a logistics company and sees a jump on a day when one colleague fixed typos in a large skill, saving it a dozen times. The company uses Claude Desktop on third-party (3P).

Skill scanning explains the jump. When it is on, each save starts a new scan, and the organization pays its inference provider for scans. One scan of a 1 MB skill or plugin can use several hundred thousand input tokens, so twelve saves mean twelve scans of that size.

Long plugins have their own pattern. Claude Desktop 20.12914.0 or later scans a longer plugin in parts, with at least one request for each part. Hamid suggests that people who maintain large skills or plugins gather their corrections and save once.